Two screens in a tax-preparation app need different things from the same agent. The chat view shows progress live, while the back office only cares when a long job changes state, and it currently finds out by asking in a loop.

A Claude Managed Agents (beta) client can follow a session in two ways. The chat view fits event streaming: the session streams events back, and the client handles `tool_use` and sends in tool results and user messages.

The back office fits webhooks, which report session state changes with no polling. Three steps are involved:

1. Register the receiving endpoint in the Console.
2. Verify each delivery with HMAC.
3. Treat the payload as thin, and follow it with a fetch to get the details.